Every Friday a craft brewery's head brewer wants to hand the week's fermentation log to an agent and get a tidy summary file back. The developer imagines the agent overwriting the log in place and the app collecting the changed copy.

A self-hosted Claude Managed Agents server with the Files API (preview) does move files in and out of sandboxes, but through two separate directories:

- A file attached as a session resource appears under `/mnt/session/uploads`, and it is read-only there.
- Whatever the agent writes under `/mnt/session/outputs` can be downloaded by clients. The server itself tells the agent about that directory.

The log therefore stays unchanged, and the summary is a new file in the outputs directory. Copying begins with the Files API on Docker Compose; on Kubernetes it must be turned on separately, and workers you start yourself need another way to move data.